Clicks from a seed catalogue's data-entry agent keep landing up and to the left of the buttons, ever since the developer began shrinking captures from 3840x2160 to 1920x1080. The resize function returns the smaller image and forgets the ratio it applied.

Claude's computer use tool reports coordinates in the pixel space of the full-display screenshots Claude receives. When Claude asks for a `left_click` at (640, 410), it means that pixel in the 1920x1080 image, and the matching point on the real screen is (1280, 820).

The application has to keep its scale factor, here 0.5, and divide by it before acting. In Python, with `perform_click` standing for the application's own click routine:

```python
scale = 0.5

def execute_click(x, y):
    screen_x = x / scale
    screen_y = y / scale
    perform_click(screen_x, screen_y)
```